**What is the MongoDB (Self-Managed MCP) thing I saw in the Claude marketplace?**

MongoDB (Self-Managed MCP) is a plugin listed in the Claude marketplace at claude.com/marketplace/plugins/mongodb-self-managed-mcp. Its listing says it connects to any MongoDB deployment through a self-managed MongoDB MCP Server, and the connection is made using your connection string. The deployments named in the listing are Community, Enterprise Advanced, a local dev container via Atlas CLI, and Atlas clusters. The plugin page has an "Add to Claude" button. Alongside the connection, the plugin includes seven skills that cover MCP server setup, client connections, natural-language querying, query optimization, schema design, search and stream processing.